Developers who write their own tool loop around `client.beta.messages.create()` in the Anthropic TypeScript SDK can still offer the model a browser. The loop picks out the reply's `tool_use` blocks whose `toolset_name` equals `browser.toolsetName` and produces a result for each. Once a result has `is_error` set, which signals a refusal or a failure, the remaining browser actions in that turn must not be run. The driver instance supplies both pieces: `browser.toJSON()` for the `tools` entry of `browser_toolset_20260801`, and `browser.toolResult()` for answering a call.

```ts
// in the request to client.beta.messages.create():
tools: [browser.toJSON()]

// for a browser tool_use block `use` in the reply:
const result = await browser.toolResult(use);
```